# Questions about reading the event log of a streamed Claude reply

These answers concern streamed replies from the Claude Platform Messages API, which reach an app as a series of named events.

**What should a full log look like?** It opens with `message_start`, at which point the content is empty. Each content block, meaning a part of the reply that holds one kind of content such as text, then contributes `content_block_start`, its `content_block_delta` events and `content_block_stop`. After the blocks come one or more `message_delta` events, and `message_stop` is last.

**Which events hold the words of the reply?** A text block's words arrive in one or more `content_block_delta` events. The `message_delta` events carry details about the reply as a whole, including the stop reason and the token count.

**The log ends at `content_block_stop`. Is the reply complete?** The app cannot treat it as complete. That event closes a single content block. Only `message_stop` signals that the app has received everything Claude sent.

**The log ends at `message_stop`. Did Claude finish its answer?** Not necessarily. A reply cut off by the request's `max_tokens` limit closes with `message_stop` as well, although it is incomplete. The `stop_reason` tells the cases apart: it is `end_turn` for a finished reply and `max_tokens` for one that reached the limit.

**One delta ends in the middle of a word. Is that a fault?** It is normal behavior, since the text of one `content_block_delta` event can end partway through a word.

**Must an app parse these events to show text?** With the Anthropic Python SDK, it can loop over `stream.text_stream`, where `stream` comes from `client.messages.stream()`. That loop reads all the events and yields only the text.